**Four authentication methods, three configuration values**

Claude Desktop on 3P offers four ways to authenticate to Claude Models on Google Cloud (Anthropic managed), which is Anthropic's Claude API billed through Google Cloud, but a hand-written configuration distinguishes them with only three values. gcloud sign-in and a credentials file both use `vendor-profile`. In-app Google sign-in, available from version 19.28495.1, uses `interactive`. A helper script, meaning an executable that prints a Google access token, uses `helper-script`. The chosen value is assigned to the key `inferenceCredentialKind`, which every method must set.